**Q: We already secure servers, laptops and SaaS apps. Does Anthropic think AI agents are just another workload under the same threat model?**

No. In "From principles to practice", the closing part of Anthropic's guide "Zero Trust for AI Agents", the company argues that agents face unique threats, different from those of traditional IT. The guide names Zero Trust as the framework for addressing those threats. It describes Zero Trust for agents as verifying every action an agent takes, granting the minimum necessary permissions, and containing damage when compromise occurs. The position therefore has two halves: the threats to agents are not the ones traditional IT deals with, and Zero Trust provides the framework to handle them.